Getting a long generation past the Claude API Python SDK's check takes one of three changes. The check raises `ValueError` on a non-streaming request with a large `max_tokens` that is expected to last more than about 10 minutes, because idle connections drop. A caller who wants only the raw event iterator can add `stream=True`. A caller who wants accumulated state can switch to `messages.stream()`, shown here with the SDK client `client`. A caller who stays non-streaming can override `timeout` explicitly.

```python
with client.messages.stream(
    model="claude-opus-5-6",
    max_tokens=64000,
    messages=[{"role": "user", "content": "Write a detailed report"}]
) as stream:
    final_message = stream.get_final_message()
```